**Who pays, and what is exposed, when the Managed Agents MCP server is on a network**

Every agent in a workspace can be listed, read and run by one token holder, and the bill lands on the server's own Anthropic credentials. The README of `managed-agents/mcp-server-typescript`, the TypeScript MCP server for Claude Managed Agents in claude-quickstarts, gives that warning about the bearer token its HTTP server accepts; the workspace in question is the one those credentials belong to. To narrow the exposure, the README points to a pair of settings in `.env.example`, named `ALLOWED_AGENT_IDS` and `ALLOWED_HOSTS`.